A context usage meter built with the TypeScript Agent SDK has to cope with values above 100 percent. When a Claude Code session is over its limit, the estimated token count exceeds the window in `raw_max_tokens`, because Claude Code doesn't clamp the estimate, and the rounded ratio of the two passes 100 as well. The unclamped estimate is `total_tokens` and the ratio is `percentage`, both fields of the `/context` type `SDKContextUsage` (exported since Agent SDK v0.3.232).

```typescript
// usage is an SDKContextUsage
const barWidth = Math.min(usage.percentage, 100);
```